A recipe-sharing site wants Claude to suggest tags for dish photos. Older photos already sit at web addresses, while fresh uploads exist only as files on the server. The developer assumed one pipeline had to serve both, and planned to publish every new upload first just to get a link.

That step is unnecessary. An image content block in the Claude API accepts its `source` in either of two forms: a URL pointing at the image, or inline base64 data, meaning the file's bytes encoded as text and placed in the request. The `type` field inside `source` names the form. In Python:

```python
hosted = {"type": "image",
          "source": {"type": "url", "url": "https://example.com/soup.png"}}

uploaded = {"type": "image",
            "source": {"type": "base64", "media_type": "image/png",
                       "data": image_data}}  # image_data: base64 string
```

Either dictionary goes in the user message's `content` list, ahead of a text block, in the call to `client.messages.create`.